**Keeping claude.ai plugins out of the terminal**

Luis writes embedded firmware and notices plugins in his Claude Code terminal sessions that he never installed; his organization turned them on for members' claude.ai accounts, and they arrive as synced plugins. On Claude Code v2.1.273 or later, this stops terminal sessions downloading and loading them:

```json
{ "syncClaudeAiPlugins": false }
```

An administrator can set `syncClaudeAiPlugins` in managed settings, and Luis can also set it himself in his user or local settings. It covers all synced plugins and can't single one out. To drop just one, he uses `enabledPlugins`, replacing `<name>` with the plugin's name:

```json
{ "enabledPlugins": { "<name>@synced": false } }
```